**Custom GitHub App for the Claude Code GitHub Action**

A custom GitHub App is one of the identities that the Claude Code GitHub Action can use with a cloud provider. It limits the action's identity to the three permissions the action uses, in contrast to the full set of the official Claude GitHub App. Register the app with webhooks disabled, because the integration doesn't use them, and grant these repository permissions:

- **Contents**: read and write
- **Issues**: read and write
- **Pull requests**: read and write